One page in the chat, ending with three actions for the week, is the form an owner receives when asking Anthropic's Small Business plugin for a growth check. An offer to save that page as a file or post it to Slack is made once and not repeated. Those output rules for Claude are set by marketing-monday, the plugin's skill for the weekly growth briefing.